According to the k12-check-for-understanding skill in Anthropic's anthropics/k12-teacher-skills repository, factor order is a convention, not a fact. Since `a × b` and `b × a` are the same number, both are defensible answers unless the stem (the question text) says which factor names the group count. The skill treats equivalent forms similarly: `1/2`, `0.5`, `2/4` and `50%` are one answer "wearing four hats", so an item offering two of them among its options has two correct answers.